**A teammate rejected my PR for putting Claude refusal fallback behind one shared feature flag. Isn't a single switch cleaner?**

Your teammate is following the best practice, which is to set fallback on the request. Fallback sends a request that a safety classifier declined to another model, so the user can usually still get an answer. A shared flag or a cached setting can drift, and when it does a request goes out uncovered with no error. The refusal won't expose the problem either, since the Claude API returns it with HTTP status 200 and a `stop_reason` of `refusal`. To detect uncovered requests, log each refusal and each response that a fallback model served, then alert on the gap between the counts.